During a weekend hackathon, a trail-mapping agent impressed everyone by rethinking a hike after each elevation query. It used Claude Mythos Preview on the Claude API. The outdoor-gear company now wants it on one of its cloud accounts: Claude Models on Google Cloud (Google managed), Microsoft Foundry (hosted on Anthropic) or Microsoft Foundry (hosted on Azure).

The rethinking is interleaved thinking, which happens between tool calls. Claude Mythos Preview supports it on the Claude API, yet none of those three platforms lists that model for the feature.

The team has two routes. It can keep Claude Mythos Preview and stay on the Claude API, or it can select a model that the target platform lists. Claude Mythos 5.2, 5.1 and 5 are available through the Messages API on the Google-managed platform and Anthropic-hosted Foundry, while Azure-hosted Foundry lists no Claude Mythos model.